A bakery chain's IP specialist has a letter claiming the sender owns a registered mark on a pastry name, and she wants to know how solid that claim looks. Step 2 of receive mode in the cease-desist skill of Anthropic's ip-legal plugin (claude-for-legal repository) gives a structured read of the assertion. It is explicitly not a legal opinion.

Claude is told to cover five things: rights validity; plausibility of confusion, similarity or infringement; overbreadth; timing; and forum, meaning where the sender would sue and whether there is a declaratory judgment opportunity for the recipient. For rights validity, asserted registrations are checked in USPTO TSDR, EUIPO eSearch and Copyright Office records, and any that look dormant or not in force are flagged. Common-law claims are judged on the evidence the sender actually cites.